**Worked example: when does Claude's skill and plugin scanning apply?**

Claude's skill and plugin security scanning is a feature that looks for malicious content in third-party skills and plugins. Anthropic announced it as a beta for Enterprise plans in the Claude changelog on August 6, 2026. The four cases below follow one Enterprise organization and apply the terms given on that date.

**Case 1: the default state.** An employee uploads a third-party skill, and the organization has left the feature as it came. No automatic scan should be expected, because scanning was off by default at announcement.

**Case 2: an upload with scanning on.** Now the feature is turned on, and the employee uploads a third-party plugin. The upload triggers an automatic check, which takes place before the plugin can run in the organization.

**Case 3: a later change.** A colleague edits that plugin some time afterward. Editing is a trigger just as uploading is, so the plugin is scanned again automatically.

**Case 4: an unfamiliar author.** Someone finds a skill from a source that the team has no reason to trust and argues that the scan makes it acceptable. Anthropic's guidance points the other way. It calls scanning "one layer of protection" and advises organizations to keep installing only from sources they trust.

Location matters in each case as well. The August 6, 2026 beta covered Claude, Claude Cowork, and Enterprise plugin marketplaces.